A partnerships lead is preparing a deal with a reseller. Before any drafting starts, she wants to check what her company has on file about that reseller and see which standard forms are available. She asks whether Claude can reach those records or only the contracts themselves.

Her company uses SpotDraft, and the SpotDraft plugin for Claude has tools beyond the contract ones. A counterparty is the other party to a contract, and two tools cover counterparties:

```
get_counter_parties
get_counter_party_details
```

Three tools cover templates:

```
get_templates
get_template_details
get_template_metadata
```

The counterparty tools spell the word as two parts, `counter_parties` and `counter_party`. The plugin also includes `get_key_pointers` and `get_analytics_catalog`. With SpotDraft connected, she asks Claude to look up the reseller as a counterparty and then the templates, two lookups that the plugin's Claude marketplace listing describes.